**Deciding where Claude Code is allowed to run**

An organization that wants to permit or forbid a type of Claude Code session has one switch for the cloud and a partial one for developers' machines. For the cloud, claude.ai admin settings include an organization-level cloud sessions toggle. For local work, Anthropic's November 23, 2026 guide to securing coding agents says admins can shut sessions off in the desktop app but have no way to do so in the terminal. The managed setting that handles the desktop app case is `disableDesktopLocalSessions`.